**Code execution plus a client-side code tool: the known pitfall**

The code execution tool can be combined on the Claude API with a client-side tool that also runs code, such as a Bash tool or custom REPL. Models that support the tool, `claude-opus-5-6` among them, can sometimes go wrong in two ways in this setup: calling the wrong one of the tools, or acting as though both environments share state. To avoid both mistakes, add instructions to the system prompt that make the difference between Anthropic's sandbox and the developer's environment explicit.